Kwame, a network administrator for a construction supplier, has entered the sign-on addresses for the "Claude" app in Okta and wonders whether he is finished. Nothing yet passes each employee's email address along, and Claude's side is still waiting for a file. Two tasks remain in the SAML configuration of Okta single sign-on (SSO) for Claude, on Team plans, Enterprise plans, and Console organizations alike.

Under **Attribute Statements** in Okta, he adds an attribute named `email` with the value `user.email`. Then he downloads Okta's **Identity Provider metadata** XML and uploads it in the WorkOS setup flow, found in Claude's Identity and access settings, when the flow prompts for it.

If his organization used group mappings, which tie Okta groups to Claude roles or seat types, he would also need a Group Attribute Statement named "groups."